A developer testing a Claude-powered order-tracking assistant for a bike shop pulled fifty real chats from the production logs. A week ago the owner agreed in general terms that logs could be used. Now the developer is about to commit the selected chats next to the test script.

One confirmation remains. In the `/claude-api build-eval` workflow, the owner reviews the actual inputs of the eval, the graded test set, before work proceeds, and says whether they represent real traffic. When those inputs come from production data, that same approval step is the point to confirm that the owner is comfortable with this exact set living in the repository. The developer shows all fifty chats and asks two things together: whether these are the right cases, and whether these particular chats may be kept in the repo.